**Comparison: what carries over between runs in Claude Managed Agents**

Claude Managed Agents, Anthropic's hosted agent harness, is meant for long-running, asynchronous, stateful work. Several kinds of state are involved, and each follows its own rule.

| Item | What it is | Rule |
|---|---|---|
| Session | One running agent instance with conversation history and sandbox state | Resumes from its checkpoint until the sandbox reaches 30 days old |
| Agent | Versioned configuration of model, system prompt and tools | A prompt or tool change is an update that creates a new version |
| Outcome rubric | The criteria for grading the work | Can be edited and kicked off again with no agent version bump |
| Memory store | A store of memories that sessions can use | Credited by the launch-your-agent design notes with improving later runs |

The last two rows matter most to the design notes in cma-primitives.md, part of the anthropics/launch-your-agent repository. In their view, Outcomes and Memory together are the payoff of a managed agent. An outcome lets the agent grade itself and decide when to stop, so one mechanism serves as quality loop and safety rail. A memory store is what makes the tenth run smarter than the first, and the notes rate it a strong candidate for the main point of difference from a chat.

Keeping state has a consequence for eligibility. Because the service is stateful by design, it does not qualify for Zero Data Retention (ZDR) or for a HIPAA BAA. Sessions and files can be deleted at any time.